**Which traffic the egress allowlist controls, and which it does not**

Web searches and connector calls in Claude Desktop on Claude for Government are not filtered by the organization's egress allowlist; searches travel through the Claude for Government service instead. A package install or shell command inside Cowork's sandbox virtual machine is filtered, and so is a page fetched by the host-side web fetch tool in Chat or Cowork. Sandboxed shell commands in Code sessions are filtered too, on macOS and Linux. The list that applies these limits is **Allowed network hosts** on the Config page.